**Starting a fund audit or collecting its documents**

An auditor asking "which funds can I audit", or a general partner (GP) typing "start my audit", is making a request to start or set up an audit. Asking to zip, export or download the audit documents of a fund is a second kind of request. Within the Carta Investors plugin for Claude, both kinds trigger the same skill for fund audit documents on Carta, which is named `carta-audit`.